**Consequences of deleting a Linked billing app, and how to start over**

Deletion of a Linked billing app (Claude Platform OAuth, beta) can't be undone and unlinks all of its customers. The client ID ceases to work, every OAuth token is revoked, and any request that bills a customer is refused. Since Anthropic sends customers no email, inform them beforehand. Offering Linked billing afterward takes a new app, which begins in testing with a new client ID. Every customer has to link it, and their earlier spend caps aren't carried over.